The webhook signing key, exported as `ANTHROPIC_WEBHOOK_SIGNING_KEY` with a value beginning `whsec_`, lets a Claude Managed Agents (beta) webhook handler verify the payloads it receives. Set it on the handler host:

```bash
export ANTHROPIC_WEBHOOK_SIGNING_KEY="whsec_..."
```

In the Python SDK, verification happens in `client.beta.webhooks.unwrap()`. Give it the raw body decoded from bytes, plus the request headers:

```python
event = client.beta.webhooks.unwrap(raw.decode(), headers=headers)
```

A valid payload comes back as the event. A signature that does not verify raises `standardwebhooks.WebhookVerificationError`.